An IT lead, Fatima, is moving 200 engineers from Claude Console to Claude Enterprise. Her current safeguard is a wiki page asking everyone to pick the company organization, not a personal account, the first time they sign in to Claude Code.

The managed setting `forceLoginOrgUUID` enforces this. Set to the Enterprise organization UUID, it blocks login to any other organization, and it belongs in every migration.

Delivery matters. Fatima should ship it as an endpoint-managed file or MDM policy, meaning IT places it on the device itself. Server-managed settings, which are defined in the admin console, only arrive after a user signs in, so they can't catch a wrong first login.

If her organization also uses server-managed settings, she must set `forceLoginOrgUUID` there too, because the two channels don't merge.